Launch is two weeks away for a nursing-shift handoff app that will pass protected health information (PHI) to the Claude API. The lead developer assumes that a sales call is the only way to get a BAA with Anthropic in place.

Eligible organizations can enable HIPAA readiness themselves in the Claude Console. An organization admin opens the Data privacy page (`platform.claude.com/data-controls/privacy`), reviews Anthropic's standard BAA and executes it. A developer who can't open that page or find the option should ask an organization admin to do it.

The Anthropic sales team (`claude.com/contact-sales`) is the route for organizations that require a negotiated BAA rather than the standard one. HIPAA readiness is enforced for the whole organization, so workloads that do not require it belong in a separate organization.